**Speed on Messages and the read-only usage-tier cap in Java**

A Console organization that sees its usage-tier spend cap among its spend limits can read that entry but not change it, because the cap is returned as a read-only spend limit. Java support for it arrived on 2026-10-15, along with `speed` as a Messages parameter, `usage.speed`, and `between_tools` among the thinking types in model capabilities. The release was Anthropic Java SDK 2.73.0.